**I thought one Deny on `CreateBatchInference` switched off batch processing routes altogether. Why are there more batch actions to worry about on Claude Platform on AWS?**

That action maps only to `POST /v1/messages/batches`, so denying it prevents new batches and leaves the other batch routes undenied. When a workspace must never hold batches, the Deny needs four more IAM actions:

| Action to deny | What it authorizes |
| --- | --- |
| `aws-external-anthropic:GetBatchInference` | Reading batch metadata and downloading results |
| `aws-external-anthropic:ListBatchInferences` | `GET /v1/messages/batches` |
| `aws-external-anthropic:CancelBatchInference` | `POST /v1/messages/batches/{id}/cancel` |
| `aws-external-anthropic:DeleteBatchInference` | `DELETE /v1/messages/batches/{id}` |

List them with `aws-external-anthropic:CreateBatchInference` in a Deny statement whose `Resource` is the workspace ARN. The list action is plural, `ListBatchInferences`, unlike the other names.